When a developer wonders whether a cached system prompt depends on the tool definitions in the same Claude Messages API request, the answer follows from ordering. Each level of a cached prompt is stacked on the levels ahead of it, and tools sit at the bottom, with system content above them and the conversation last. Claude prompt caching calls the result a cache prefix, and it creates prefixes in the fixed order `tools`, then `system`, then `messages`.